# Reading the Status of an MCP Specification Enhancement Proposal

Major changes to the Model Context Protocol (MCP) are proposed mainly through Specification Enhancement Proposals, or SEPs. A SEP gives a concise technical specification of a proposed feature along with the rationale for it, and it carries a status that says where the proposal stands. Eight statuses exist: Draft, In-Review, Accepted, Final, Rejected, Withdrawn, Superseded and Dormant.

Two of the eight concern review. **Draft** describes a proposal that has a sponsor and is going through informal review. **In-Review** describes a proposal that is ready for formal review, which is the job of the Core Maintainers. The distinction between these two labels is the kind of scrutiny involved: informal for a Draft SEP, formal for one marked In-Review.

Another two concern proposals that have been approved, and they are easy to confuse. **Accepted** means that the SEP has been accepted and that its reference implementation is still awaited. **Final** means that the SEP has been finalized and that its reference implementation is complete. Acceptance alone therefore does not make a SEP Final. What separates the two statuses is whether the reference implementation has been finished.

A reader who meets an unfamiliar SEP can sort these four labels with two questions. For a proposal under review, is the review informal (Draft), or is the proposal ready for the Core Maintainers' formal review (In-Review)? For an accepted proposal, is the reference implementation outstanding (Accepted) or done (Final)?